**Keeping sources, instructions and schedules together week after week**

Reporting on one campaign every week means reusing the same data sources, the same instructions and the same scheduled runs. Claude Cowork offers a way to keep all of these attached to each other. The user starts from the working folder that already contains the campaign's files, such as `Campaigns / Spring-Launch / performance`, and creates a Cowork project from it.